An event planner builds a seating layout on a Zoom whiteboard and, once it is final, wants her app to change how the board is shared without her opening the menu each time. Her freelance developer asks which permission the app should request.

The endpoint is "Update whiteboard share setting", the single entry in the Whiteboard Settings table of the granular OAuth scopes reference. That reference, `granular-scopes.md`, belongs to the oauth skill of the partner-built Zoom plugin in Anthropic's knowledge-work-plugins repository and matches Zoom API endpoints to scopes, the permission strings an app is granted. It lists two scopes for this call:

- `whiteboard:update:share_setting`
- `whiteboard:update:share_setting:admin`

Because the call changes an existing setting, the action part of the name is `update`, and the resource part is `share_setting`.